**Attributing iteration usage to a model**

To group per-iteration token counts by model in a beta Messages API response from the Claude API, read `model` on the entries of `usage.iterations`, and allow for two gaps. On `message` entries the value may be null, and `compaction` entries lack the field altogether. Entries of type `advisor_message` (advisor sub-inference usage) and `fallback_message` do name their model. The counts themselves are uniform across types, since every entry includes `input_tokens`, `output_tokens`, `cache_creation_input_tokens`, `cache_read_input_tokens` and `cache_creation`.